Embeddings supplied by Voyage AI and a vector database held in memory are the two pieces that Anthropic used for a first working Retrieval Augmented Generation (RAG) system with Claude. The embeddings come from Voyage AI, a provider with its own API key. This combination makes up the basic RAG system, Level 1, in the Claude Cookbook RAG guide dated July 2, 2024.